A strategy lead at a regional bank has been asked by her board where AI that can carry out work on its own would pay off first. She needs a short list to start the discussion and does not want a catalog of every possible idea.

Chapter 4 of Anthropic's financial services guide to building autonomous AI agents names four high-impact use cases:

- fraud detection and prevention
- customer service automation
- portfolio optimization and advisory
- code modernization

The guide sets a condition on this list: organizations can take advantage of autonomous agents across these areas "with the right agentic foundations in place." It also introduces the four with the word "including," so they are examples from a wider variety of uses. She can give the board the four areas as candidates and present the foundations as the prerequisite for any of them.